**Should my first message to a Claude Managed Agent tell it to `git clone` our project, or is there a cleaner way?**

There's a cleaner way. Claude Managed Agents has a session resource of type `github_repository`. When you list one in `resources` at session creation, the repository is cloned into the session container during initialization, so the code is already on disk before the agent begins execution. From there the agent can read files, edit them, commit and push, running `git` through its `bash` tool.

```ts
const session = await client.beta.sessions.create({
  agent: agent.id,
  environment_id: envId,
  resources: [
    {
      type: 'github_repository',
      url: 'https://github.com/owner/repo',
      authorization_token: process.env.GITHUB_TOKEN,
    },
  ],
});
```

That example uses the TypeScript SDK's beta namespace. The resource covers filesystem and git access only; opening pull requests additionally requires GitHub MCP server access.